**Must I nest dictionaries inside dictionaries to describe `properties` in a raw schema for Claude's C# SDK? It's getting ugly.**

An anonymous object handles the nested part. For structured outputs, which make Claude's response follow your JSON schema, `JsonOutputFormat.Schema` is a `Dictionary<string, JsonElement>` with one entry per JSON Schema keyword. Each value comes from `JsonSerializer.SerializeToElement`, so `"properties"` can be an anonymous object and `"required"` a string array:

```csharp
Schema = new Dictionary<string, JsonElement>
{
    ["type"] = JsonSerializer.SerializeToElement("object"),
    ["properties"] = JsonSerializer.SerializeToElement(new
    {
        name = new { type = "string" },
        demo_requested = new { type = "boolean" },
    }),
    ["required"] = JsonSerializer.SerializeToElement(
        new[] { "name", "demo_requested" }),
    ["additionalProperties"] = JsonSerializer.SerializeToElement(false),
},
```

Every object in the schema needs `additionalProperties` set to `false`, and unsupported schema features cause a 400 error.